Running a script and editing a file produce different result blocks under the Claude API's code execution tool, which gives Claude a sandboxed container on Anthropic's infrastructure. Consider a task in which Claude writes a Python file and then executes it from the shell. The outcome of writing the file is found in `text_editor_code_execution_tool_result`. The output of executing it is found in `bash_code_execution_tool_result`, and success or failure is indicated by the `return_code` inside that block.